**Design note: token control for a long agent loop on the Claude API**

**Context.** The agent runs a tool loop, a series of Claude API requests with tool calls in between, and thinking is active so that Claude reasons before it responds.

**Limits.** We use two mechanisms with different jobs. `max_tokens` is enforced: thinking and text together cannot exceed it. It applies to a single request, though, and each request in the loop gets its own, so it doesn't bound the task. We size it with room for both reasoning and reply, because an undersized value truncates the answer. For the task overall we supply a task budget, which tells Claude how many tokens the loop has to work with. Claude treats the budget as a target, and we make no assumption that it stops spending at that number.

**History.** Thinking blocks retained from earlier turns are charged as input at the full length of the reasoning, on models that keep them. Thinking block clearing would remove them. We reserve it for points where the old reasoning has little further use, since clearing discards that reasoning and causes prompt cache misses from the first cleared block onward.

**Accounting.** Two details shape the cost dashboard:

1. Progress updates are included in `usage.output_tokens` at full length but are absent from `usage.output_tokens_details.thinking_tokens`. The dashboard must not label them as thinking.
2. Compaction summaries, advisor calls and pre-fallback attempts (those made before a server-side fallback) are missing from both counts. We read them from `usage.iterations`. No thinking figure can be shown for them, because those entries lack one.